**Q: My understanding is that the Zoom Video SDK on Windows and Mac lets you choose between SDK-drawn video and raw frames, while Linux only gives you the raw frames. Have I got that right?**

Yes. The Zoom plugin's Linux Video SDK guide, in Anthropic's knowledge-work-plugins repository, compares the three platforms this way. Windows has a Canvas API, where the SDK renders to an HWND, and also a Raw Data Pipe that delivers YUV420 frames. macOS has the same pair, with the Canvas API rendering to an NSView. Linux has no Canvas API, which leaves the Raw Data Pipe and its YUV420 frames as the only option, and the application must draw those frames itself.